**Briefing: details to check when maintaining a Claude Managed Agents agent that uses web_fetch**

These four points from the Claude Managed Agents beta API concern an agent's versions and the URL sources of its `web_fetch` tool, meaning the settings that decide which sources contribute URLs the tool may fetch.

**Versions have their own endpoint.** List Agent Versions returns the list of an agent's versions and is called with this request:

```
GET /v1/agents/{agent_id}/versions
```

It sits beside Get Agent, which is `GET /v1/agents/{agent_id}`, and Update Agent, which is `POST /v1/agents/{agent_id}`.

**Null does not block a source.** The `BetaManagedAgentsWebFetchURLSources` object reports which sources supply fetchable URLs. When one of its keys is null, that key was not set, and all URLs from that source are allowed.

**Three "none" values fail.** `BetaManagedAgentsWebFetchURLSourcesParams`, the object used to set these sources, has three keys. The API rejects a configuration in which all three are "none".

**Tool names are case-sensitive.** A tool listed in an "only" or "except" filter is identified by the `name` field of a `BetaManagedAgentsWebFetchURLSourceToolReference` object. The comparison is exact, so `web_fetch` and `WEB_FETCH` count as two different names. The field has a minimum length of 1 character and a maximum of 128.